Getting stopped servers onto a new release of self-hosted Claude Managed Agents on Kubernetes normally takes one Helm command, issued in the new archive's top directory. Deployments that use autoscaling need more, because for them the ordinary upgrade leaves stopped servers stopped, and starting them takes the two steps meant for autoscaled servers. The ordinary command upgrades the `cma-server` release from the server chart with your server values file:

```bash
helm upgrade cma-server kubernetes/server/chart --namespace cma-server -f cma-server-values.yaml --wait
```